Yusuf is writing a TypeScript `switch` for a dashboard that shows where a team's data is kept on the Claude platform. He has handled "inside" and "outside" and wonders whether two branches are enough.

A third is needed. In the beta Workspaces API on the Claude platform, storage is a union type, meaning that a value is one of several alternatives. There are two such unions, each with three variants:

```
BetaStorageMember = BetaInternalStorage or BetaExternalStorageMember or BetaNoStorage

BetaStorageMemberParam = BetaInternalStorageParam or BetaExternalStorageMemberParam or BetaNoStorageParam
```

The branch that Yusuf missed is `BetaNoStorage`. The two unions line up one to one: each variant of `BetaStorageMemberParam` carries the name of its `BetaStorageMember` counterpart with `Param` added. He writes three cases, for internal, external and no storage, and repeats the pattern wherever his code handles the `Param` union.